So far, Hana has sent Claude only written questions from her Python scripts. Now her catering company needs the words from a photographed menu board, and she has to send a picture and an instruction together.

In the Anthropic Python SDK, both go into one user message whose `content` is a list of blocks. An image block carries the picture as a base64 string (the file's bytes encoded as text), and a text block carries the instruction. The Claude Cookbook transcription examples place the image first.

```python
message_list = [
    {
        "role": "user",
        "content": [
            {
                "type": "image",
                "source": {
                    "type": "base64",
                    "media_type": "image/png",
                    "data": base64_string,
                },
            },
            {
                "type": "text",
                "text": "Transcribe this text. Only output the text and nothing else.",
            },
        ],
    }
]
response = client.messages.create(model="claude-opus-5-5", max_tokens=2048, messages=message_list)
```

Here `base64_string` holds Hana's encoded PNG of the menu board, and `client` is created with `Anthropic()` after `from anthropic import Anthropic`.